# Worked example: a connector's first weeks in the Claude directory

Priya maintains an MCP server for her company's project tracker and has submitted it to the Claude directory as an MCP connector. She follows it in the developer portal at claude.ai/directory/manage, where a card at the top of the connector's page shows its status.

**Going live.** The card reads **Approved**, which means Anthropic approved the listing but it isn't in the directory yet. Priya selects **Publish** without editing first, because an edit at this stage would return the listing to draft for another review. The status becomes **Published**.

**The label.** Her listing shows **Community**. Her manager asks whether something went wrong, and Priya explains that Community is the label a published connector receives by default. When he asks her to apply for **Verified**, she tells him she can't, because no application for that label exists.

**Changing the listing.** A week later she rewrites the listing's text and submits the edit. The card says whether that edit is in review, and the live listing remains until the edit is approved. Editing is one of three management tasks available for a connector's listing. The other two are reading reviewer feedback and checking the connector's metrics, which cover health and usage for a published connector.

**Longer-term plans.** Her team asks whether publication locks them in. It doesn't: Priya can still update the MCP server after the listing is live, and she can delist it if the company retires the tracker.

**Questions for Anthropic.** For a connector, the channel is `mcp-review@anthropic.com`. Priya would include the listing's name, the organization she submitted from, and the status the portal shows.